Telling and showing are both used for out-of-catalog requests in the Acme Insurance prompt that Anthropic provides as a Python example for the Claude API. On the showing side, a sample customer asks about commercial insurance for small businesses. The sample assistant says it isn't offered at this time and then mentions car insurance and electric car insurance. On the telling side, a numbered rule directs the assistant to state politely that the company doesn't provide an unlisted insurance type. The dialogue lives in the `EXAMPLES` string, and the rule lives in `ADDITIONAL_GUARDRAILS`.